**We want data before we ask Anthropic for more Claude API capacity. Where should I look?** *My manager wants to see our real peaks first.*

Open the **Usage** page in the Claude Console at `platform.claude.com/spending/api-usage`. Alongside its token and request charts, it has two separate charts devoted to rate limits: **Rate Limit - Input Tokens** and **Rate Limit - Output Tokens**. Each one plots metrics for a given rate limit, for example the limit on one model. They help you judge how much headroom remains for growth, spot when you might be reaching peak use, work out which rate limits to request, and learn how to improve your caching rates. The third of those uses is the one your manager is asking about.